Priya runs a small tutoring business in Melbourne and uses Claude to draft practice questions. After reading about Australia's online safety rules, she begins to doubt whether Anthropic is meeting them. Her worry is about the company's conduct under those rules, and she has no particular chat reply to point to.

Anthropic has a channel for this. Users in Australia can report concerns about Anthropic's compliance with the Digital Industry Standard, abbreviated as the DIS Standard. Priya opens the Claude Help Center article titled "Report a Concern: Australian DIS Standard compliance" and follows the reporting link in its opening sentence. That link is offered to users in Australia, which includes her, and its subject is Anthropic's compliance with the DIS Standard.